"Did someone read this?" asks a teammate at a veterinary-scheduling startup, pointing at a `cmek_preserve` entry in the company's Compliance API Activity Feed. The startup's reminder service runs on the Claude Messages API with Access Transparency enabled, the feature for eligible customers that records Anthropic staff viewing covered content.

The developer explains the difference between the two event types. A human view by an Anthropic employee is written as `anthropic_access`. Model serving, safety classifiers and abuse-detection pipelines handle content as part of normal operation and never generate that event, because Anthropic's automated safety systems run in a secured pipeline with no interactive human access.

Automated processing can initiate exactly one kind of event: the `cmek_preserve` preservation record, where CMEK stands for customer-managed encryption key. To count human views, the team tallies `anthropic_access` activities and tracks `cmek_preserve` records separately.